The `?officecdn=` parameter goes at the end of the manifest download address for Claude for Microsoft 365, the early access Office add-in in Claude for Government, and selects the cloud. GCC High tenants add `?officecdn=gcch`, DoD tenants add `?officecdn=dod`, and GCC tenants can add `?officecdn=gcc`.

```text
https://<claude-for-government-host>/office/manifest-fedstart.xml?officecdn=gcch
```

Choose the cloud before the first deployment. A later change means removing the add-in in the Microsoft 365 admin center, downloading the file again with the new parameter, and deploying the new file.